# Choosing a source for the Monitor tool: `command` or `ws` (Python Agent SDK)

The `Monitor` tool in the Claude Agent SDK for Python lets Claude react to things as they happen. It runs a source in the background and hands Claude each event, which removes the need to poll. A call names one source only, either `command` or `ws`, and never both or neither.

**Pick `command` when a shell script can print what matters.** Every line that the script writes to stdout counts as one event, and the watch is over as soon as the script exits. A command started by Monitor is subject to the same permission rules as one started by the `Bash` tool.

```python
{
    "command": "tail -f build.log",
    "description": "Build log",
    "timeout_ms": 600000,
}
```

**Pick `ws` when the events already arrive over a WebSocket.** The value is a dict with a `url` string and an optional `protocols` list of strings, and each text frame becomes one event. This source needs Claude Code v2.1.195 or later.

```python
{
    "ws": {"url": "wss://example.com/events", "protocols": None},
    "description": "Deploy events",
}
```

**Two inputs apply to either choice.** `description` is a short string that appears in notifications. `timeout_ms` is an optional deadline in milliseconds. The second example omits it and so gets the default of 300000 (five minutes). The input accepts values up to 3600000, yet the deadline that actually takes effect is never longer than 1800000 (thirty minutes).

| Question | `command` | `ws` |
| :- | :- | :- |
| What is one event? | A stdout line | A text frame |
| What is supplied? | A shell script | `url` and optional `protocols` |